`disableDesktopLocalSessions` turns off Code sessions that run on the device in the Claude desktop app. It suits deployments where developers should work on remote machines over SSH. The key has managed scope, meaning it belongs in the settings an organization deploys. The desktop app reads it and needs Claude Desktop v1.37937.0 or later to do so, while the Claude Code terminal CLI ignores it. It is unset by default, so local sessions are available.